Adding up per-member rows for Claude Tag, the Claude product in Slack, can give less than Claude Tag's total token usage. Some usage belongs to no single user, such as channel `monitoring` and `proactive` responses Claude initiated, so it carries a null ID, as does usage outside Claude Tag. Members appear under Slack user IDs like `U0123ABCDEF` rather than claude.ai user IDs. The dimension is `claude_tag_user_id` on `GET /v1/organizations/analytics/usage` (Claude API, beta), and it works with neither the `rbac_group_ids[]` filter nor `group_by[]=rbac_group_id`.